**Q: Why does the quote-build skill in Claude for Manufacturing insist on labelling where every machine hour came from? An hour is an hour, surely.**

Two hours that look identical on paper can deserve very different amounts of trust. The `quote-build` skill belongs to Anthropic's Claude for Manufacturing plugin, in the GitHub repository anthropics/claude-plugins-official, and its reference file `hours-ladder.md` requires every machine hour on the internal quoting sheet to say where it came from. The file's reasoning is practical. An estimator handed "op 20: 9.5 min/pc" cannot tell whether that figure was read off a current routing or produced by Fusion using library feeds. Without the label, the estimator has no way to know which kind of number is on the sheet, or how far to rely on it.